`org_user_trusted_devices_revoked` is the Claude Compliance API activity type recording that an organization admin revoked a member's trusted devices and signed the member out of all active sessions. GET `/v1/compliance/activities` returns it as an `OrgUserTrustedDevicesRevoked` object. `user_id` is the member's tagged ID, `devices_revoked_count` is the number of trusted devices revoked, and `sessions_revoked_count` is the number of active sessions the member was signed out of. The `completed` boolean says whether the operation completed fully. False records an attempt that revoked the counted credentials but failed before finishing.